A veterinary-scheduling startup set `inference.provider` to `vertex` on its self-hosted Claude Managed Agents server, and the developer now needs a checklist for the colleague who administers Google Cloud.

With `vertex`, model calls go to Claude Models on Google Cloud (Google managed), and the server authenticates with Google Application Default Credentials. These come from one of two sources: the file that `GOOGLE_APPLICATION_CREDENTIALS` names, or the service account that Compute Engine, Cloud Run, or GKE attaches. The checklist has three items:

1. The identity has the `roles/aiplatform.user` role on the project.
2. The project has the `aiplatform.googleapis.com` API enabled.
3. The project has the Claude models that the agents use enabled.

If the startup uses a credentials file on Docker Compose, both the variable and the file must be passed to the server. On Kubernetes, the server chart passes no Google Cloud variables, so workload identity supplies the credential.